A paralegal notices that every investigation log and summary she opens begins with the same label, while a friend at another company sees different wording. She wants to know where that text comes from.

Both use the employment-legal plugin from Anthropic's claude-for-legal repository. Its internal-investigation skill opens every file, log, memo and summary it produces with a work-product header, a label that reflects the protection the document is intended to have. Claude takes the header from under `## Outputs` in the plugin's configuration file:

```
~/.claude/plugins/config/claude-for-legal/employment-legal/CLAUDE.md
```

The header differs by user role, which is covered under `## Who's using this`, so a difference in role can account for different wording. The skill also has Claude read the escalation table and any noted investigation protocols from that same file. The header is important to include, but it does not itself establish privilege.